Microsoft Foundry can serve as the inference provider, meaning the service that answers model calls, for a self-hosted Claude Managed Agents server. In that configuration the server's connection goes to Microsoft Foundry and not directly to Anthropic. The model is nevertheless operated by Anthropic, and Anthropic processes the calls that the server makes.